Tomás is writing a bash script for a Claude Code plugin. It has to find the root of the user's project, locate helper files shipped with the plugin, and behave differently when not running locally.

Command hooks, the hooks that execute bash commands, get environment variables for this. The hook-development skill in Anthropic's plugin-dev toolkit lists four:

- `$CLAUDE_PROJECT_DIR` holds the project root path.
- `$CLAUDE_PLUGIN_ROOT` holds the plugin directory and is the one to use for portable paths.
- `$CLAUDE_ENV_FILE` is for SessionStart only and names the place to persist environment variables.
- `$CLAUDE_CODE_REMOTE` is set if Claude Code is running in a remote context.

Tomás uses the first for the project, the second for his helper files, and tests whether the fourth is set. The skill also advises quoting variables, as in `cd "$CLAUDE_PROJECT_DIR"`, since unquoted ones carry an injection risk.